**Skill versions live under the skill, so I guessed memory history would be `/memories/{memory_id}/versions`. Is that the URL?**

That analogy doesn't carry over. In Claude Managed Agents, memory versions (the immutable snapshots taken per mutation) hang off the memory store, not off a single memory:

```
GET /v1/memory_stores/{memory_store_id}/memory_versions
GET /v1/memory_stores/{memory_store_id}/memory_versions/{version_id}
```

The first line is ListMemoryVersions. To see the history of one memory, pass its ID through the `memory_id` filter there. The second line is GetMemoryVersion, which returns the fields you see in the list together with the version's full `content`. Its path needs the store ID and the version ID only. Both are beta endpoints that use the `agent-memory-2026-07-22` header.